**A hijacked agent during staging**

A penetration tester plants instructions in a document that a staging agent will read. Since the agent is allowed to request new access there, she asks how far it can get.

According to the openshell-policy threat model in anthropics/claude-quickstarts, for Claude Managed Agents sessions in NVIDIA OpenShell sandboxes, it can get as far as the ceiling. In the Discover phase, with proposals on, an agent following injected instructions is held by that signed maximum "and nothing tighter": it can ask for each ceiling rule and be given it. A person reads the diff before any of it reaches other sessions.

Two things do not count as controls here. One is `grow`, the service that decides proposals. The other is the "used it" test in `promote`, because the agent decides what it uses.